A single hook, `register.ts`, makes up the whole list of included components for a Claude marketplace plugin that claims to select the Claude model and effort for each task and helper agent. Its listing shows the name `register.ts` with the type Hook beside it and nothing further. That one-component plugin is ModelMancer.